The `canUseTool` callback and the `AskUserQuestion` tool cover most approval and clarification scenarios in the Claude Agent SDK. The callback receives Claude's requests to use tools that nothing earlier in the permission flow has approved or denied, and the tool carries Claude's clarifying questions. The SDK offers two other ways to get input from users: streaming input and custom tools.